A first-grade reading specialist wants a page of words printed big enough for six-year-olds to point at and read, plus a vocabulary sheet of terms and meanings for herself. Both look like grids to her.

The `k12-lesson-plan-creation` skill in anthropics/k12-teacher-skills separates them in `lesson.json`, the file that holds a lesson's content as blocks. A `table` without `headers` holds term/definition pairs or label/value reference rows, which suits the vocabulary sheet. A `table` or `data_table` with `headers` holds real tabular data with column labels, such as misconceptions, scaffolds or the data set students analyze. Setting `display: "large"` renders the cells in big centered type, making a word grid that young students point to and read.

```json
{"type": "table", "headers": ["Short a", "Long a"], "display": "large",
 "rows": [["cap", "cape"], ["tap", "tape"]]}
```